**Wording the confirmation dialog**

"This signs the person out of our workspace only," reads the draft confirmation text in a language school's staff portal. One tutor also teaches for another company that uses Claude and has an individual plan of her own, so the developer checks whether the sentence is true.

It isn't. With the Claude Enterprise Admin API's beta request `POST /v1/organizations/users/{user_id}/sign_out`, only the OAuth tokens are limited to the organization that sends it. Sign-in sessions, trusted devices (those registered for sensitive actions), and push-notification registrations belong to the person's account. The tutor therefore loses them for her other organization and for her individual plan too.

Accurate text would say that the person is signed out of Claude everywhere, while apps are disconnected for this organization only. The portal's key needs the `write:members` scope, and raw HTTP requests need `anthropic-beta: admin-user-sign-out-2026-10-08`.